ProGuard is a possible cause of Zoom SDK crashes, according to the Zoom plugin's SDK logs reference in Anthropic's knowledge-work-plugins repository, which says to disable ProGuard/R8 for Zoom SDK classes. It does so with two rules in `proguard-rules.pro`:

```
-keep class us.zoom.** { *; }
-keep interface us.zoom.** { *; }
```

To check an Android app for crashes, the reference reads logcat filtered to the `ZoomSDK` tag:

```
adb logcat -s ZoomSDK:V
```